At a university lab, a researcher named Oren is prototyping a headset experience in which remote colleagues appear among real and virtual objects. His team draws its graphics with its own rendering code, and he wants live session audio and video to pass through it.

The partner-built Zoom plugin in Anthropic's knowledge-work-plugins GitHub repository lists this as "Experimental mixed-reality collaboration", the last of its five Unity scenarios for the Zoom Video SDK. In this scenario, session media is integrated with custom rendering pipelines such as the one Oren's team wrote.

The scenario carries a condition: "Explicit fallback when wrapper feature parity is incomplete." Incomplete feature parity means the wrapper used to reach the SDK from Unity does not match the full set of features. Oren's design therefore needs a stated alternative for the cases in which the wrapper falls short, and he should note that the plugin labels the scenario experimental.